Nadia maintains an internal support bot built as an Agent SDK application, and one morning it prints an error about a process exiting. She looks through Claude Code's own messages for a match and wonders why the wording feels different from what she sees in her terminal.

The message belongs to a group called wrapper and IDE errors. A wrapper is the program that launches Claude Code on a person's behalf, such as an IDE extension or an Agent SDK application. These errors are printed by that launching program, not by Claude Code itself. Examples include `Subprocess initialization did not complete within 60000ms`, `Claude Code process exited with code N` and `Could not locate the Claude CLI on PATH`. For the process-exit error, Nadia can run `claude` in a terminal in the same project, where the failure usually reproduces with its real error message.